# Worked example: production and sandbox accounts behind one MCP URL

A team has two accounts with an issue tracker, `acme-prod` and `acme-sandbox`, both reached through `https://mcp.example.com/mcp`. Its agents in Claude Managed Agents authenticate with workload authorization grants (WAG, in beta), which let an agent call an MCP server as itself through a `wag` credential in a vault.

The issuer URL identifies the team's organization in every grant and is identical for both accounts, so it can't tell them apart. The `aud_tenant` field does that job. Its name means "audience tenant": the audience is the authorization server receiving the grant, and the tenant is the team's account there.

The team creates two vaults with one credential each. This request adds the production credential:

```bash
curl --fail-with-body -sS \
  https://api.anthropic.com/v1/vaults/vlt_011CZkZDLs7fYzm1hXNPeRjv/credentials \
  -H "Authorization: Bearer $(ant auth print-credentials --access-token)" \
  -H "anthropic-version: 2026-10-21" \
  -H "anthropic-beta: managed-agents-2026-04-01" \
  -H "content-type: application/json" \
  -d '{
    "display_name": "Tickets",
    "auth": {
      "type": "wag",
      "mcp_server_url": "https://mcp.example.com/mcp",
      "scope": "tickets:read",
      "aud_tenant": "acme-prod"
    }
  }'
```

The second request targets the other vault's ID and sets `aud_tenant` to `acme-sandbox`. Both identifiers fit the format, which is up to 256 printable ASCII characters without spaces. The single scope is also well within bounds, since `scope` accepts up to 16 OAuth scope values in 512 characters, apart from scopes that Anthropic reserves.

Each session then references only the vault for the account it should reach, because a session uses one credential per server URL. The `wag` type has no matching rules of its own. Duplicates within a vault and matches across several vaults are handled as they are for other MCP credentials.